**Measuring a resumed turn that two models served**

Consider a turn that one Claude model begins and another finishes, while the Claude SDK resumes it automatically under the Resumable Messages beta. The figures in `usage` describe just the model that served last. Had a single model handled everything, those figures would be the total for the whole turn. To account for every model involved, read `usage.iterations`.